**Claude reaches Vercel without a person's credential**

When Claude looks up a Vercel deployment from a Claude Tag channel, it is not borrowing the credential of the person who asked, or of any other person. The access runs on a credential that belongs to Claude. This is how the Claude Tag Vercel connector works: Claude connects to Vercel with its own access token in channels where the connector is on.